Every deadline in a payroll vendor's task tracker skips weekends and starts when a ticket is opened. The developer wiring in Anthropic's reports of potentially harmful Claude messages almost reuses that rule, and it would give the wrong date.

Under Enterprise Frontier Safeguards, which is in beta, each report is a Safety Case with a response window of 7 calendar days. Weekends count, and the clock starts at the case's `created_at` value, the time Anthropic sent it, however late your system first notices it. Compute the due date from that field.

Should those 7 days pass without a valid response, Anthropic closes the Safety Case. A team that can't finish in time should tell its Anthropic account team before the window ends. That message doesn't move the date, because the Safety Case still closes on time.